Some landing pages from a website builder arrive with the HTML cut off partway through the footer. The developer added a retry loop, which often pays for another truncated page. The failed Claude API responses share one detail: `stop_reason: max_tokens`.

That value means the attempt hit the output cap in the request's `max_tokens` parameter. The fix is to raise `max_tokens` to 64,000.

A higher ceiling can look like an invitation to spend more, but Anthropic's tests found that cost per solved task did not rise. The limit was also rarely reached, with only 7 of about 18,000 turns running longer than 64,000 tokens. These results are Anthropic-internal and directional, not guarantees, so after the change the developer should track cost per finished page and count any responses that still stop at the cap.